A sector analyst covering six companies lost two days to travel, and one of them reported three days ago. He wonders whether he can still send out his note as usual. The timeliness checklist in the earnings-analysis skill, from Anthropic's anthropics/financial-services repository, sets the expected window: an earnings update should be published within 24-48 hours of the earnings release. The skill's best-practices reference also says speed matters and warns that publishing 5+ days after earnings loses relevance. A report that misses the window can still go out, on one condition. If it comes later than 48 hours, it should be acknowledged as a "delayed reaction". At three days, the analyst's note is past that mark, so it needs the acknowledgment.